Claude has to be told how to call each installed design and prediction tool before it can run a binder design loop on someone's machine. In a run of Binder Gauntlet, the miniprotein binder skill in Anthropic's `anthropics/life-sciences` marketplace for Claude Code, the user supplies those instructions in one place and writes no other file. That one file is `TOOLS.md`, which is made by copying the example shipped with the skill:

```bash
cp ~/life-sciences/binder-gauntlet/TOOLS.md.example TOOLS.md
```